**Q: I'm in Accept edits mode in Claude Desktop's Code tab, and it started asking before it moves or renames files. I thought that mode let file operations like that through. Is this a bug?**

It's intended. Claude Desktop v18.57950.2 (2026-12-09) changed Accept edits mode in Code to ask before running the `mv` command. The exception is when an allow rule approves the command. If you want `mv` to run without a prompt, add an allow rule such as this one:

```
Bash(mv *)
```

Without a rule that approves it, expect the question when Claude wants to run `mv` in Accept edits mode.